tres-report-analyzer, a skill in the TRES Finance plugin for Claude Code, has a checklist for the two TRES ERP reports, Pre-Sync and Post-Sync. It looks at the configuration status breakdown, meaning how many items are ready and how many are misconfigured. It also looks for missing account mappings, reviews failed syncs and their error patterns, and runs a debit/credit balance check.